# Decision guide: code, an LLM judge, or a person?

Each field in an eval of Claude models needs a grader. Three questions settle which one.

| Question about the answer | Grader if yes |
|---|---|
| Can an exact check decide it? | Code |
| Could two different sentences both be right? | An LLM judge, a second model that checks the answer |
| Does it come down to judgment? | A person |

Claude Academy's Meridian example, built around a fictional engineering consultancy's project reports, sorts its fields this way. A `project_id` such as `MER-2524` is right or wrong, so code compares it. The `schedule_status` can only be `on_track`, `at_risk`, or `delayed`, so code handles that too. The `top_risk` field is a sentence, and code can't determine whether two different sentences describe one risk, so the judge takes it.

One group of cases fits two graders. When a report has no risk section, the expected `top_risk` is `null`, which an exact match can verify. The demo recorded in August 2026 used this overlap for the judge's first run: 10 missing-risk cases answered by three models, 30 answers in all. The judge matched the code grader on every one. Claude Sonnet 5 and Claude Opus 5 each scored 10 of 10, and Claude Haiku 4.5 scored 5 of 10. Those figures belong to that run, and newer models will produce different ones.